Four manifest keys of the Claude Office add-in each require the customer to register its own Entra (Azure AD) app, according to the claude-for-msft-365-install plugin:

| Manifest key | Reason |
|---|---|
| `graph_client_id` (Outlook) | Microsoft Graph permissions are consented against the customer's app, not Anthropic's |
| `entra_scope` | The access token must be audienced to the customer's API resource |
| `gateway_auth_source=entra` | The gateway, or a Foundry resource, validates a token audienced to that resource |
| `graph_cloud` other than `global` | Anthropic's app exists only in the commercial cloud |

Setting any one of these keys is enough to trigger the requirement.